**Minimum cloud resources for EFS: bucket, key, or both?**

*I'm filing a ticket with our infrastructure team before we set up Enterprise Frontier Safeguards on Claude Platform. What do they need to provision?*

A storage bucket is the one mandatory item. Enterprise Frontier Safeguards (EFS), which is in beta, needs a bucket that your organization owns. An encryption key of your own is a choice: any workspace without one uses an Anthropic-managed key.

After your team creates the resources, you add them in the Claude Console. Open the Data retention page (https://platform.claude.com/data-controls/retention) and select **Organization** at the top of the page. Both the bucket and the key are added from that organization-level view.